**Compacting right after a research phase ends**

*My Claude agent has clear phases, and I'd like to compact the context at a boundary I pick. We have Python and TypeScript versions on the tool runner. What do I need, and will it work on my model?*

Use the runner's on-demand methods: `compact_before_next_turn()` in Python (`anthropic` 1.7.0 and later) or `compactBeforeNextTurn()` in TypeScript (`@anthropic-ai/sdk` 0.127.0 and later). Both require the beta `compact-2026-09-04`. The earlier beta, `compact-2026-01-12`, belongs to server-side compaction through a `compact_20260112` edit and is not the one these methods use.

For your model question, check the Availability section of `https://platform.claude.com/docs/en/build-with-claude/compaction-on-demand`, which names the supported models and platforms. The tool runner itself is also in beta.